Noor, a freelance front-end developer, starts work on a client's repository from her browser and later spots a branch whose name is a few unrelated words. She wonders whether something went wrong.

The name is expected behavior in Claude Code on the web as of version 2.1.334. That release changed new cloud sessions on a repository to start without waiting for a descriptive branch name, meaning one that says what the work is about. If no such name is ready, the branch gets a random-word name.

A random-word branch therefore tells Noor only that no descriptive name was ready when her cloud session began. The random name is the fallback and is used only in that case.